Storage that belongs to the customer and Safety Case review by the customer's own people come together in one Anthropic offering. Under this arrangement, Sealed Safety Data lands in the customer's storage, and Anthropic retains neither prompts nor responses, which makes it Zero Data Retention (ZDR). It is meant for organizations that use the most capable Claude models, and only eligible organizations can have it. The offering is called Enterprise Frontier Safeguards, abbreviated EFS, and it is still in beta.